`quickdesign video upscale` is the last of three steps in the upscale pipeline of the QuickDesign skill in the claude-plugins-community repository. Segments are first made with `quickdesign video generate`. They are then joined by `ffmpeg` with `-c copy`, which the skill describes as mux-only with no quality loss. The joined `final.mp4` is finally upscaled with the Topaz provider to 4K and saved as `final-4k.mp4`.

```bash
quickdesign video generate ... -o seg1.mp4
quickdesign video generate ... -o seg2.mp4

ffmpeg -f concat -safe 0 -i concat.txt -c copy final.mp4

quickdesign video upscale ./final.mp4 \
  --provider topaz --resolution 4k -o ./final-4k.mp4 --wait
```